**Workspace, usage, cost, and rate limit endpoints on Claude Models on Google Cloud (Anthropic managed)**

These four groups of endpoints share an addressing rule: requests to them go to the base URL without the workspace. Two more interfaces follow the same rule, namely the Activity Feed and the Safety Cases API, which is in beta. The workspace endpoints are included even though workspaces are what they manage, so check the base URL in any client that calls them.